**Purpose and limit of Anthropic's data processing on Team and Enterprise plans**

Providing the Claude service is the purpose for which Anthropic processes the data that Users submit in a Claude for Work account. That processing happens only as the customer instructs, where the customer is the organization holding the Team or Enterprise plan. Handling data on the customer's behalf and under its instructions in this way is what it means for Anthropic to act as the "Processor" of that data.